**Q: Advisor tool, Claude C# SDK. I can't find it under `Anthropic.Models.Messages`. Where is it?**

You're looking in the non-beta namespace, and the advisor tool is a beta feature. Its type is `BetaAdvisorTool20260301`, and `BetaTool*`-style beta request types belong with `Anthropic.Models.Beta.Messages`. Send the request through `client.Beta.Messages.*`, for example `client.Beta.Messages.Create(...)`, instead of `client.Messages.*`.

One detail can trip you up when you switch. Both `Anthropic.Models.Messages` and `Anthropic.Models.Beta.Messages` define a class named `MessageCreateParams`. For a request carrying `BetaAdvisorTool20260301`, choose the one from the beta namespace, because it has to match the client path that you call.